**When a Get RBAC Role call fails, is the HTTP status all I have to go on? Two different problems seem to share a 400.**

There is more detail in the response body. For `GET /v1/organizations/rbac_roles/{rbac_role_id}` on the Claude API, the endpoint's specific error code is the value of `error.details.error_code`. That field separates `organization_type_not_supported` from `parent_organization_required`, which both use status 400, and it holds `rbac_role_not_found` for status 404.

Your handler should not assume those three codes cover every failure, because the endpoint can also return the Claude API's general HTTP errors, as any method can. Get RBAC Role is a beta endpoint, and the RBAC Roles API is limited to Claude Enterprise organizations.